**`sessions_interrupted_total` (Claude Code self-hosted runner)**

`sessions_interrupted_total` is a Prometheus counter on the runner of a Claude Code self-hosted environment (public beta on Team and Enterprise plans). It increments when the runner itself terminates a session's child process for an operational reason that is neither a session success nor a runner fault. A drain is one such reason, for instance a Kubernetes rolling restart sending `SIGTERM`. Another is terminating a session that passed its `--kill-session-after-min` limit and was still on the runner when the `SELF_HOSTED_RUNNER_MAX_LIFETIME_GRACE_MS` grace window ended.